Hana asked Claude Code to "make search better" on her library's catalog site. The changes came back, but neither she nor Claude had a way to tell whether the job was done.

What was missing is success criteria, an explicit statement of what "correct" looks like. Claude needs to be clear on that to be confident in its results, and the time to spell it out is when writing the plan. In Claude Code's Explore, Plan, Code, and Commit workflow, the plan is what Claude uses to measure success.

On her next attempt Hana writes the criteria into the plan: a search by author surname finds that author's books, capitalization makes no difference, and an empty query shows a prompt instead of an error.